**CMEK setup order on Claude Models on Google Cloud (Anthropic managed)**

CMEK, short for customer-managed encryption keys, starts with a request rather than a Console action on Claude Models on Google Cloud (Anthropic managed). The order is:

1. Ask your Anthropic account representative to turn on CMEK for the Anthropic organization that account setup created.
2. Open the Claude Console.
3. Work through the CMEK setup for Google Cloud KMS, which has you create the key, add it, verify it, and attach it.

The key involved is your own Google Cloud KMS key.